Logging and progress notifications in the Model Context Protocol (MCP) are entirely optional to implement. They are purely user experience enhancements that help people understand what is happening during long-running tool operations. An application is free to ignore them completely, to show only certain types, or to present them in whatever way makes sense for it.